**Tracing tool calls and results in a finished run**

After an agent completes a task in Claude Managed Agents (beta), a developer often wants the record of tool calls and results without the user and agent messages around them. The session's event list can be narrowed to that record in Python:

```python
tool_events = client.beta.sessions.events.list(
    session.id,
    types=["agent.tool_use", "agent.tool_result"],
)
for event in tool_events.data:
    print(event.type, event.processed_at)
```

The loop reads the matching events from `data`. The narrowing comes from naming `agent.tool_use` and `agent.tool_result` in the `types` filter.